**Mapping SCIM and SAML to OneLogin's Email field for Claude**

OneLogin's Email field resolves an SSO/SCIM email mismatch with Claude once both mappings point to it. In Applications → [Claude app] → Parameters, the admin finds the email row used for SCIM provisioning and changes its Value to Email. On the SSO tab, or Parameters for SAML attributes, the admin sets the SAML email attribute to that same field, then clicks "Save." Each mapping is updated on its own, and a full re-sync must follow. The fix applies to Enterprise plans and Console organizations using SCIM.